**Claude Desktop's helper program on the remote machine**

The helper program is a program that Claude Desktop runs on the remote machine of an SSH session. After you change a proxy or CA variable in a file other than `settings.json` on a Linux remote machine, such as `/etc/environment`, stop the helper so that sessions get the new value. Quit Desktop and end the helper's processes on the remote machine, but don't delete the `~/.claude/remote/` folder. Doing this interrupts any tasks that you have running.